**Q: Our pilot ran Claude Desktop on a third-party provider through MDM, and now we're switching to the Enterprise Admin Console. Do pilot users lose their local work?**

That case is what the automatic import of earlier third-party sessions is for. It applies to computers that already ran Claude Desktop on 3P (the third-party provider setup) under an earlier configuration. It runs once per computer, in the background, and brings over local data such as sessions, projects, and memory.

It doesn't bring over claude.ai history, which still needs the import wizard. Update those devices to 5.11492.0 or later before users sign in, because earlier releases migrate fewer items. The automatic import is on by default in console organizations.